**`values.yaml` and the install name in Helm compromise commands**

`values.yaml` and the install name `mcp-tunnel` are the defaults behind the Helm commands for responding to a compromised Claude Enterprise MCP tunnel. They hold unless a particular step says otherwise. An install that was given another install name uses that name wherever `mcp-tunnel` appears in its steps and commands, such as in this one:

```bash
helm uninstall mcp-tunnel -n mcp-tunnel
```